**Organization webhooks on the Claude API: an overview**

An organization webhook endpoint is a URL that Anthropic calls with events about your organization, for example when an encryption key stops working. The feature is in beta on the Claude API, and its beta header is `webhooks-2026-10-07`. Endpoints are managed through the Admin API under `/v1/organizations/webhooks`, and for some event types also in the Claude Console.

Each endpoint subscribes through its `enabled_events` list, which you set when you create or update it, and it receives the event types on that list. Three groups of types describe the state of an organization:

- User profile events report that Anthropic restricted or banned one of your user profiles, or that the restriction or ban ended.
- Encryption key events report that your key management service (KMS) keeps refusing one of your customer-managed encryption keys, or that the key works again.
- Customer-owned storage events report that one of your buckets failed Anthropic's daily check, or passes it again.

The first group comes with a caveat. Delivery of `user_profile.enforcement_action_opened` and `user_profile.enforcement_action_resolved` isn't live, and Anthropic doesn't send either one. Registering an endpoint for them is still allowed, so a team can write its handler against the published event format.

Availability depends on the organization, and requests return a `404` until the feature is turned on. Three cases are checked in order, and the first that fits decides. An organization with HIPAA readiness enabled can't use organization webhooks. One that can use customer-managed encryption keys has them. Every other organization, including one with only customer-owned storage, has to ask its Anthropic account team for access.